`claude-fable-5-2` or `claude-mythos-5-2` in the top-level `model` field of a Messages API request makes Claude Fable 5.2 or Claude Mythos 5.2 the executor, the model doing the work. Both target demanding reasoning and long-horizon agentic work. If the request includes the beta advisor tool, the advisor (the model consulted for guidance) must be one of those same two models. Anything else returns a `400 invalid_request_error`. A valid Python tool definition for either executor:

```python
tools = [
    {
        "type": "advisor_20260301",
        "name": "advisor",
        "model": "claude-mythos-5-2",
    }
]
```